# Post-incident review (hypothetical): the environment with no `networking` field

**Context.** A team runs a translation agent on Claude Managed Agents (beta). Its tools run in a cloud environment, the sandbox that Anthropic hosts. During a routine check, an engineer noticed that the script creating the environment never sent `networking` (`Networking` in C# and Go).

**Why it mattered.** A create request without that field might end up with `unrestricted` networking. The agent reads documents submitted by outsiders, and a prompt injection in one of them could copy files out through any host within the sandbox's reach. Network access is granted per host and not per operation, so a reachable host can receive a `git push` or a published package as easily as it serves a download. The attacker would not need the team's keys either. The sandbox uses whatever credential a command supplies, including one planted in the text being translated.

**What the team changed.**

1. Every create request now sets `networking` to `limited` and names only the hosts the agent needs.
2. A proposed `*.` wildcard was dropped, along with a shared-hosting domain where anyone can publish. Only hosts the team operates or trusts remain in `allowed_hosts`.
3. The sessions already in progress were stopped and replaced with new ones, because a running session can keep its old limits until it ends.

**A concern that proved unfounded.** One engineer feared that the shorter list would cut the agent off from its glossary files, its memory store and its attached GitHub repository. Attached files, memory stores and GitHub repositories stay available no matter what `allowed_hosts` contains, so none of them needed an entry.